Claude Haiku 5.5 subagents on coding tasks proved to be an alternative to lowering effort, not an improvement on it, so compare them with lower effort first. Anthropic tested them on an internal coding benchmark on Claude Managed Agents. Added to Claude Opus 5.5 at `medium` with a short delegation prompt, they reduced cost per attempt by 32% and the pass rate by about 4 percentage points (95% interval 1.3 to 7.1). A mix of `low` and `medium` effort without subagents would give about that result at that cost.